The A280 check in Binder Gauntlet, a de novo miniprotein binder skill from the anthropics/life-sciences repository, is a count of two residues: tryptophan (W) and tyrosine (Y). A280 is absorbance at 280 nm, used to quantify protein. When both counts are zero, the protein cannot be quantified that way, and Claude flags the design for the lab. The skill's developability reference notes that this situation is common for small helical designs.